Parallel tool calls on the Claude API can combine a server tool, which Anthropic executes, with a client tool, which the developer's code executes. If one group of calls pairs `web_fetch` with a user-defined `run_command`, the API does not run `web_fetch` yet. It returns the response immediately so the application can execute `run_command` first. The fetch takes place only when the next request delivers the client `tool_result` blocks.